The teaser skill of the Investment Banking plugin, in Anthropic's anthropics/financial-services repository, specifies three items for the header of an anonymous sell-side teaser. The first is a deal code name in the form "Project [Name]". The second is a sector descriptor, for which the skill's example is "Leading Specialty Industrial Services Platform". The third is the label "Confidential — For Discussion Purposes Only".